**Q&A: budgets, MCP and agentic payments at Magnific**

**How can someone use Magnific from inside Claude?**
Magnific, an AI creative platform, offers its tools as an MCP server. Through it, a person working in Claude can create Magnific assets with no need to open the app, and some creators make whole videos this way. VP of Engineering Francisco Castro recounted one test that asked for a 3D scene with no text primitives available. Claude Opus, in a version he didn't name, chose by itself to generate ten textured 3D models and upload them through the MCP to compose the scene.

**What spending controls does the Magnific Agent have?**
The Claude-based Magnific Agent displays approval and cost cards ahead of any credit spend. Spending limits and hard-stop guards hold long runs within budget.

**Can Claude pay Magnific directly?**
Anthropic's case study describes this as a next step. Magnific said it was working with Stripe to bring agentic payments to its MCP server.

**Which standard would the payments use?**
They would use the Machine Payments Protocol, an open standard that Stripe co-authored to let agents pay for services themselves.

**How would a budgeted brief work?**
Given "a launch campaign for the new collection, no more than $50," Claude would price each step, generate the assets and pay as it goes.

**What is Magnific aiming for?**
Nacho Marcos, Head of Enterprise Platform and Monetization at Magnific, put it this way: "Agents arrive with a brief and a budget. We want Magnific to be among the first creative platforms they pay for directly, with a plan ready for whoever comes back every day."